**Q: My assumption is that Claude Code hooks run somewhere remote with restricted rights. Is that correct?**

No. Claude Code hooks, the custom shell commands that fire on session events, execute in your local environment and with your own user permissions. A hook receives information about the triggering event through stdin, and it communicates back to Claude Code through exit codes and stdout. Anthropic's December 11, 2025 article on configuring hooks says this arrangement gives you precise control over Claude Code's behavior without modifying the tool itself. You write the command, register it in your settings files, and Claude Code runs it when the event occurs.